**An agent that stops over small things**

A developer builds a data-migration agent on Claude Opus 5.6 to move customer records between two CRM systems. Overnight runs keep ending early. One run paused because the migration would change some "last modified" timestamps. Another stopped when a second agent left a note saying "careful with the contacts table," and half the records were never moved.

Both symptoms match a known tendency. In agentic tasks, where the model works through several steps with tools, Claude Opus 5.6 can be more cautious than the job needs. It might pause over a minor side effect, or read another agent's warning as a binding rule and leave work unfinished. The remedy is prompting: instructions at the end of the system prompt that tell Claude Opus 5.6 when to continue, when to check in, and when a user's permission is enough.